Is one approval handler enough? A coworking space's developer has an agent that runs shell commands, calls an external calendar server, and uses an in-house door-badge function. He planned three handlers, plus a blanket "yes" for every call.

In Claude Managed Agents (beta), one handler covers all three. Calls surface as `agent.tool_use`, `agent.mcp_tool_use` or `agent.custom_tool_use` events. Each event whose `evaluated_permission` is `"ask"` gets one `user.tool_confirmation` event. The field is `evaluatedPermission` in Java and PHP and `EvaluatedPermission` in C# and Go.

The blanket reply has to go. Confirming an event with any other value returns a 400 error, and that includes calls the server denied under the `auto` policy, which a client cannot override. On Amazon Bedrock, an `agent.custom_tool_use` event has `evaluated_permission` only if one of the agent's custom tools sets a `permission_policy`.